**Q: Is it true that the Claude Code engineering director once got a standing meeting canceled just by asking why it existed?**

Yes, by her own account. Speaking at Code w/ Claude SF 2026, Fiona Fung, Director of Engineering for Claude Code and Claude Cowork, described a team she was once on that held an expensive weekly review with a large number of people in a meeting room. Attendees stayed on their laptops, looking up only to deliver their status report before going back to their screens. Fung asked: "Why are we having this meeting again? It seems like an expensive use of our time." She said that single question made everyone realize the review wasn't needed, and the team canceled it.